One set of source material can be returned in three forms within a single conversation: a slide, a spreadsheet or a written brief. Anthropic's case study on Box lists this among the results Box achieved with Claude. The file types covered are PowerPoint, Excel, Word and PDF, and Box did not have to run a separate code-execution environment to produce them. The product that does this work is Box's AI agent, the Box Agent.